**When Claude Code applies organization settings without asking**

A developer in an interactive session may receive server-managed settings, the policy an organization Owner configures on claude.ai, with no approval prompt. Claude Code v2.1.315 and later does this only if three checks pass together. First, the fetch goes to `api.anthropic.com` using a Team or Enterprise claude.ai login stored by `claude auth login` or `/login`. Second, the device's managed settings file or MDM policy either omits `forceLoginOrgUUID` or lists the login's organization in it. Third, on v2.1.337 or later and only where that key is omitted, `allowedAdminConsoleOrgUUIDs` is likewise omitted or lists the organization.